A CTO at a software agency hesitates before investing in cost dashboards and measurement for Claude Code on Google Cloud. His developers hand Claude new kinds of tasks every few months, and he wonders whether any measurement scheme will be obsolete by next year.

The claude.com article "Manage costs and demonstrate ROI for Claude Code on Google Cloud," published October 27, 2026, anticipates that change. It expects both the way organizations use Claude Code on Google Cloud and the value they get from it to evolve as the amount and type of delegated work keep getting deeper and more diverse. Its answer is the control → track → prove framework: set guardrails, watch where spend happens, and attribute the value it produces. The article calls this framework "a stable starting point for measuring every aspect and outcome of your Claude Code deployment."